New Claude Tag agents appear often in Slack: one for every group DM, one for every direct message from a member who has no Claude account, and one for a new channel (with exceptions, such as a public channel shared across Enterprise Grid workspaces). If Google Cloud refuses such an agent's token, see whether the provider's attribute condition lists exact subjects, because that form rejects any subject not yet added. Regardless of the condition's form, also add the agent to IAM grants or VPC Service Controls rules naming agents individually.